If a domain is added to the allowlist, or the network access mode is changed, while a Claude Cowork conversation is active, that session won't pick up the change. The fix is to start a new conversation, because Cowork applies its network settings at the moment a session is created. This timing holds for Team and Enterprise organizations that present Chat and Cowork as separate options.